**CRLF and non-UTF-8 content in security patches**

CRLF line endings and non-UTF-8 content pass through the fix job of the Claude Security plugin for Claude Code without alteration. Whatever bytes git emitted as the diff for a finding are the diff bytes the user receives. The patch specification's term for this property is "byte-faithful", and it applies to each `F<n>.patch` file rendered by the script `patch_artifacts.py`.